**Runbook: trying effort levels for a new Claude API feature in C#**

Use this procedure when a feature built on Anthropic's C# SDK needs an effort level and nobody has chosen one yet. The example feature turns meeting notes into action items.

**Step 1. Record the input size.** Count the tokens of a sample prompt before sending any generation request, so that the team knows how large the input is.

```csharp
MessageTokensCount count = await client.Messages.CountTokens(new MessageCountTokensParams {
    Model = "claude-opus-5-6",
    Messages = [new UserMessageParam { Content = meetingNotes }],
});
long inputTokens = count.InputTokens;
```

**Step 2. List the candidates.** The SDK's `Effort` enum offers four levels: `Low`, `Medium`, `High` and `Max`.

**Step 3. Build the request with effort and adaptive thinking together.** Combining an effort level with `ThinkingConfigAdaptive` is the SDK's way to control cost against quality. Keep adaptive thinking fixed and vary only the level.

```csharp
MessageCreateParams Build(Effort level) => new MessageCreateParams {
    Model = "claude-opus-5-6",
    MaxTokens = 16000,
    Thinking = new ThinkingConfigAdaptive(),
    OutputConfig = new OutputConfig { Effort = level },
    Messages = [new UserMessageParam { Content = meetingNotes }],
};

var response = await client.Messages.Create(Build(Effort.Medium));
```

The `level` variable is assigned directly, since `ApiEnum<string, Effort>` has an implicit conversion from the enum. It goes inside `OutputConfig`, never on the request's top level.

**Step 4. Compare and decide.** Repeat the call for each level under consideration, have someone who attended the meeting read the action items, and write the chosen level into the feature's configuration.